A hospital facilities manager named Tom added an AI agent to his scheduling team and assumed good habits would form by themselves. They haven't. He asks a colleague what the teams that do this well have in common.

The colleague points him to "Building Effective Human-Agent Teams," a course on Claude Academy. Its answer is that the best teams of people and AI agents rely on very intentional practices and norms. They have four things: clear roles, a written north star (the goal everyone works toward), the right information access, and trust.

For Tom, that becomes four decisions to make on purpose. He defines a role for each person and for the agent, writes the goal down, puts the context the agent needs where it can reach it, and extends the agent's autonomy as it shows that it is reliable.